**The Coursera Connector for Claude: An Overview**

The Coursera connector is an integration listed in the Claude marketplace on claude.com. Its tagline reads "Transform your prompts into active skill-building," and its purpose is to bring an organization's trusted Coursera catalog into Claude conversations. It does this by integrating Claude with the organization's learning content, so that the catalog becomes part of the flow of a chat.

Discovery is the first function. From inside a conversation with Claude, a user can find five kinds of learning content through the connector: courses, short videos, hands-on projects, learning paths and certificates.

Practice is the second function. The marketplace listing says that the connector goes beyond simple search and makes active learning a native part of the user's day by dynamically generating real-world practice scenarios. Professional role plays are the example that the listing gives. These scenarios, according to the listing, are grounded in verified learning material.

The two functions share one foundation, which is learning content. The search side surfaces items from the organization's Coursera catalog, and the practice side, as the listing describes it, builds exercises that rest on verified material.